**My understanding is that Zoom's H.323/SIP device endpoints have nothing but `:admin` scopes. Correct?**

Correct, going by the granular OAuth scopes reference in the partner-built Zoom plugin for Claude. Its "H323 Devices" table covers four endpoints, and each lists a single scope with the `h323_device` prefix and the `:admin` suffix:

| Endpoint | Scope |
|---|---|
| Create a H.323/SIP device | `h323_device:write:device:admin` |
| Update a H.323/SIP device | `h323_device:update:device:admin` |
| Delete a H.323/SIP device | `h323_device:delete:device:admin` |
| List all H.323/SIP devices | `h323_device:read:list_devices:admin` |

No unsuffixed form and no `:master` form is listed for any of the four.